**Q: Did Anthropic ever put out a proper how-to for making skills for Claude?**

Yes. On January 29, 2026, Anthropic published "A complete guide to building skills for Claude," which is offered as a download. A skill is a way to teach Claude a workflow once so that Claude applies it consistently afterward. The guide walks through three stages of working with skills: building them, testing them and distributing them. Its scope takes in two kinds of use, standalone workflows and MCP-enhanced integrations, so it is written both for people who want a skill by itself and for people pairing one with an MCP integration.